**I added `Bash(rm *)` to my deny list so the agent can never delete files. That covers it, doesn't it?**

Only partly. In the Claude Agent SDK, this scoped deny rule matches commands as written:

```python
disallowed_tools=["Bash(rm *)"]
```

`Bash` stays available to Claude. A call that matches `rm *` is denied in every permission mode, and even `bypassPermissions` doesn't override that. Other `Bash` calls aren't caught by the rule, though, and `/bin/rm` is one of them. Those calls fall through to the permission mode, the session's global setting for tool use. If you want no `Bash` calls at all, use the bare name, `disallowed_tools=["Bash"]`, which removes the tool definition from the request.